**Prompting Claude Opus 5 for workbooks and presentations**

Claude Opus 5 both generates and works with complex spreadsheets that have multiple sheets and non-trivial formulas. It also produces well-structured slide decks. Office and document tasks like these are among its improvements over Claude Opus 4.8. Whenever the output has to follow a particular style or template, include that style or template in the prompt.